# True or false: five claims about Claude Sonnet 5.6 and its neighbors

**1. "Claude Sonnet 5.6 will be retired on December 21, 2027."**
False as worded. The commitment is retirement not sooner than that date. The model was released on December 21, 2026, has the status Active (latest), and is described by Anthropic as "the best combination of speed and intelligence".

**2. "A prompt cache read costs 10% of base input on every Claude model."**
False. The rate is 5% on Claude Sonnet 5.6, Sonnet 5.5, Opus 5.6, and Opus 5.5. It drops to 2.5% on Claude Fable 5.2, Fable 5.1, Mythos 5.2, and Mythos 5.1. The 10% figure covers other models.

**3. "Claude Fable 5.2 has an earlier reliable knowledge cutoff than Claude Sonnet 5.6."**
True. Claude Fable 5.2 and Claude Haiku 5.5 are at June 2026, while Claude Sonnet 5.6 and Claude Opus 5.6 are at October 2026.

**4. "A million tokens always holds about 750k words."**
False. That estimate fits models from before the current tokenizer, which arrived with Claude Opus 4.7. On the current tokenizer, 1M tokens is roughly 555k words or 2.5M Unicode characters.

**5. "Claude Sonnet 5.5 and Claude Sonnet 5.6 are both listed for 300k-token batch outputs."**
False. On the Message Batches API, the beta header `output-300k-2026-03-24` supports up to 300k output tokens for Claude Sonnet 5.5, Sonnet 5, Sonnet 4.6, Haiku 5.5, Opus 5.5, Opus 5, Opus 4.8, Opus 4.7, and Opus 4.6. The list omits Claude Sonnet 5.6.